An online course platform drafts feedback on student essays through a bulk Claude job. The developer needs one pass over the output that stores good feedback, logs failures and notes essays that were never processed, without loading everything into memory.

The Python SDK for the Message Batches API supports this with `client.messages.batches.results()`. Iterating over it streams the results in memory-efficient chunks and yields them one at a time. A `match` on `result.result.type` picks the handling, and `result.custom_id`, the identifier assigned at submission, says which essay it is:

```python
client = anthropic.Anthropic()

for result in client.messages.batches.results(
    "msgbatch_01HkcTjaV5uDC8jWR4ZsDV8d",
):
    match result.result.type:
        case "succeeded":
            print(f"Success! {result.custom_id}")
        case "errored":
            print(f"Error {result.custom_id}")
        case "expired":
            print(f"Request expired {result.custom_id}")
```

The developer swaps each `print` for the real action. A fourth type, `canceled`, exists for requests left unsent when a user cancels the batch.